**Q: I've integrated plenty of table tools, so let me check: does Zoom Canvas for Claude list the same number of tools for columns as for rows?**

Yes, the Zoom Canvas listing on the Claude marketplace has four data table tools for columns and four for rows. The column tools are:

```
canvas_data_table_create_column
canvas_data_table_list_columns
canvas_data_table_update_column
canvas_data_table_delete_column
```

The row tools are:

```
canvas_data_table_create_rows
canvas_data_table_query_rows
canvas_data_table_update_rows
canvas_data_table_delete_rows
```

Both groups have create, update and delete tools. They differ in the fourth verb: columns have `list` and rows have `query`. The names also differ in number. All four row tools use the plural `rows`, whereas the column tools use the singular `column`, except for `canvas_data_table_list_columns`.